How the effect expected in the trial being forecast is derived from earlier data receives the fullest treatment in reports from Anthropic's Clinical Trial Forecast skill. A reader should find the supporting evidence, the alternatives that were considered, and how sensitive the estimate is to every step, all set out completely. This derivation anchors the report's Summary, its narrative and its appendix alike. The requirement comes from the skill's report style guide, `prompts/STYLE_GUIDE.md`, in the anthropics/life-sciences repository.